Thirty hours of self-taught React went into one product manager's website, and a single day with Claude was enough to refactor and improve all of its code. During that day she also gained features that she had long wanted and had been unable to implement on her own. The account comes from Holly Li, product manager for Figma Make, as quoted in Anthropic's Figma case study.